**The `anthropic_beta_bedrock_memories` data source**

`anthropic_beta_bedrock_memories` is a data source in the Anthropic Terraform provider, which is installed from the source address `anthropics/anthropic` and is in public beta. It lists the memories held in a memory store. Its one required argument is `memory_store_id`, a string holding the ID of the store to list from; such IDs take the form `memstore_...`. Every other argument is optional.

```hcl
data "anthropic_beta_bedrock_memories" "example" {
  memory_store_id = "memstore_..."
}
```